**Joining a Zoom meeting from a web page: signature, init, join**

The Zoom Meeting SDK for Web embeds Zoom meetings in web applications. The zoom-meeting-sdk-web skill, part of the partner-built Zoom plugin in Anthropic's knowledge-work-plugins repository, describes its core workflow as three steps taken in order.

First, the page obtains a signature from the application's backend. The signature is a JWT that encodes six values: `sdkKey` (newer apps use `clientId`), `meetingNumber`, `role`, `iat`, `exp` and `tokenExp`. A `role` of 0 marks a participant and 1 marks a host. The last three values are times: when the signature was issued, when it expires, and when the token expires.

Second, the page calls `init()` to set up the SDK. In Client View, the full-page integration built on the `ZoomMtg` object, the one required option is `leaveUrl`, the address the browser is redirected to after leaving the meeting.

Third, `join()` enters the meeting. Client View's `ZoomMtg.join()` needs the `signature`, the `meetingNumber` (a string or a number) and a `userName`. It also accepts `customerKey`, a custom identifier limited to 36 characters, and `userEmail`, which is optional except for webinars, where it is required.

Both `init()` and `join()` report their outcome, either through `success` and `error` callbacks or by resolving a Promise. Client View uses callbacks, so the join call sits inside the success callback of the init call:

```javascript
ZoomMtg.init({
  leaveUrl: 'https://yoursite.com/meeting-ended',
  success: () => {
    ZoomMtg.join({
      signature: signature,
      meetingNumber: '1234567890',
      userName: 'User Name',
      success: (res) => console.log('Joined meeting:', res),
      error: (err) => console.error('Join error:', err)
    });
  },
  error: (err) => console.error('Init error:', err)
});
```